An engineering manager named Leila has been asked a simple question by her director: the developers already use Claude.ai, so what would Claude Code add? She needs one clear sentence for the meeting.

The key differentiator is that Claude Code works as an AI agent. An AI agent is software that interacts with its environment and performs actions to complete a defined goal. For Leila's developers, the environment is their files, their terminal and their codebase, and Claude Code has direct access to all three. With Claude.ai, a developer copies and pastes code back and forth. With Claude Code, the developer states a goal and the tool does the work itself. Leila's sentence can be short: Claude Code differs from Claude.ai because it acts as an agent.